Knowing that a deployment runs on Foundry is not enough to tell whether Claude Fable 5.1 or Claude Opus 4.7 can take an advisory token total for an agentic loop. Hosting decides it. Eight models are listed under Anthropic hosting and not under Azure hosting: three Fable models, three Mythos models, Claude Opus 5.6 and Claude Opus 4.7. As a result, the task budgets beta in the Messages API covers 14 models on Microsoft Foundry (hosted on Anthropic) and only six on Microsoft Foundry (hosted on Azure).